An IT administrator at a property investment firm keeps an inventory of the tools his colleagues use. An analyst has asked to add a Spanish real estate plugin to Claude, and he wants to record what comes with it and which address it talks to.

The plugin is Fragua Data Spain, and its Claude marketplace listing names three parts under "What's included". The first is a connector, the part that links to an outside service. It is also called Fragua Data Spain, and it connects to this host:

```
apiv2.atlas-reanalytics.com
```

The other two parts are skills, which supply guidance. One is `fragua-data-spain-governance`, which guides Spanish real-estate analyses. The other is `get-started`, which explains how to ask for data. His inventory entry therefore shows one connector, one host and two skills.